When a vendor relationship has a DPA, which governs data protection obligations, but no AI addendum, an AI addendum gap check is called for. That check is one of several stages that follow the loading of the practice profile. Before it come identifying what kind of document is at hand (terms of service, AI provisions in a main agreement, or an AI addendum) and a term-by-term review. After it comes a consistency comparison against the team's AI policy. These are the steps that the vendor-ai-review skill in anthropics/claude-for-legal's ai-governance-legal plugin sets for Claude.